**`mcpServerStatus()` and `get_mcp_status()`**

`mcpServerStatus()` in the TypeScript Claude Agent SDK and `get_mcp_status()` in the Python Claude Agent SDK are the calls to poll when you need to confirm whether a Model Context Protocol (MCP) server needs credentials. MCP servers connect an agent to external tools. Polling is needed because the `mcp_servers` array of the system init message may still show `pending` for a server that needs authorization at the moment the message is emitted.